The claude-desktop-buddy firmware, Anthropic's ESP32 desk pet for the Claude desktop apps, is flashed with PlatformIO Core. After installing PlatformIO Core, run:

```bash
pio run -t upload
```

A device that was flashed before should be wiped first:

```bash
pio run -t erase && pio run -t upload
```

Once the firmware is running, everything can also be wiped from the device itself: hold A → settings → reset → factory reset → tap twice.